The owner of a neighborhood bakery has seen payroll reports so crowded with columns that his eyes slide past the numbers that matter. He asks what a pay review actually needs to show him before he signs off.

The payroll-prep skill in Anthropic's Small Business plugin answers this with a design principle for its run sheet, the document an owner reads before approving payroll. The owner is checking two things, in a fixed order. First, does anyone's line look wrong? Second, can the business afford the total? Every element on the sheet serves one of those two checks. The skill's reason for leaving out everything else is that extra material is "clutter that makes the skim less careful." For the baker, that means he scans each employee's hours and pay for errors, then looks at the total cash needed.